A meetup talk is due Thursday, and the speaker, who built a book-recommendation kiosk for a public library on Claude Opus 5.5, wants one slide on how Anthropic assessed the model's safety. So far the slide holds secondhand quotes collected from forum posts, and he would prefer to cite Anthropic directly.

The document to cite is the Claude Opus 5.5 system card. It contains the safety evaluations for the model and the decisions made about deploying it, which are the two topics the slide is trying to cover.

The card is hosted on anthropic.com, not under platform.claude.com where the API guides are. The address is https://www.anthropic.com/claude-opus-5-5-system-card. This card is specific to Claude Opus 5.5, so the slide should name that version next to anything quoted from it.